A Linux systems administrator at a research lab keeps custom builds of two helper programs in a directory at the front of everyone's `PATH`. She had counted on Claude Code's sandbox picking them up, and after an update it launches the system copies instead.

This is a breaking change in Claude Code 2.1.346 on Linux. The sandbox now starts the system's `bwrap` and `socat` even if other copies come first on `PATH`. Reordering `PATH` therefore doesn't change which ones it runs.

To pick different ones, she uses two managed settings: `sandbox.bwrapPath` for `bwrap` and `sandbox.socatPath` for `socat`. Setting these to her custom builds makes the sandbox use them in place of the system's copies.